Priya runs internal tooling for a freight company. She has written a prompt that lists numbered summaries of shipping procedures and asks Claude to choose the most relevant ones inside `<relevant_indices>` tags. What she lacks is the request that sends it.

This job is reranking, in which Claude reorders results from a vector search. The Claude Cookbook guide "Retrieval augmented generation" (July 2, 2024) makes the call with the `anthropic` Python library:

```python
response = client.messages.create(
    model="claude-haiku-5-5",
    max_tokens=1024,
    messages=[{"role": "user", "content": prompt}],
    stop_sequences=["</relevant_indices>"],
)
```

The model is `claude-haiku-5-5` and `max_tokens` is 1024. The whole prompt, query and summaries included, travels as a single user message. The stop sequence is the closing tag, `</relevant_indices>`, which gets trimmed from the reply. Priya needs an Anthropic API key, and `client` is her Anthropic client.